Spend alerts in Claude Enterprise notify admins at two thresholds: 75% and 90% of an organization spend limit. Anthropic's illustration of the feature shows the Updates tab of Admin Notifications carrying an "Approaching spend limit" notice at 90%, with Dismiss and Manage options. The alerts are among the analytics and cost controls that Anthropic announced for Enterprise accounts.